Claude Platform on AWS exposes the beta Update External Key endpoint, which partially updates an organization's CMEK config, at a regional `aws-external-anthropic` host. The curl request is signed with AWS SigV4 and includes a session token and a workspace ID header.

```bash
curl https://aws-external-anthropic.$AWS_REGION.api.aws/v1/organizations/external_keys/$EXTERNAL_KEY_ID \
    -H 'Content-Type: application/json' \
    -H 'anthropic-version: 2026-10-21' \
    --aws-sigv4 "aws:amz:$AWS_REGION:aws-external-anthropic" \
    --user "$AWS_ACCESS_KEY_ID:$AWS_SECRET_ACCESS_KEY" \
    -H "x-amz-security-token: $AWS_SESSION_TOKEN" \
    -H "anthropic-workspace-id: $ANTHROPIC_AWS_WORKSPACE_ID" \
    -d '{}'
```

Fields to change go in the JSON body.